Preparing a lunchtime talk, a backend engineer named Jonas needs a simple way to explain which Model Context Protocol (MCP) types describe information and which describe delivery. His slides currently mix the two.

SEP-1319, an MCP proposal created on 2025-08-08, draws the line he needs by naming two layers. The data layer is the "what": a payload definition that does not depend on any transport and represents the core information exchanged, with `CallToolRequestParams` as the example. The transport layer is the "how": a protocol-specific wrapper that describes the way the data is sent, such as the JSON-RPC `CallToolRequest` object. One snippet shows both, with the wrapper pointing to the payload:

```ts
export interface CallToolRequest extends Request {
  method: "tools/call";
  params: CallToolRequestParams;
}
```

Jonas can put the tool's `name` and `arguments` on his data slide, and the `method` string on his transport slide.